Whether the intervention is a drug or a device changes what Claude writes in the protocol synopsis. A device is described by name, classification and a short statement of intended use, and its phase is entered as "N/A" or "Pivotal Study". A drug is described by name, dose, route and frequency, and its phase is "Phase 2" or "Phase 3". Either way, the comparator or control is described alongside the intervention. This branching belongs to the Synopsis instructions of the clinical-trial-protocol skill in Anthropic's anthropics/healthcare GitHub repository.